**Traffic is separated in our main Claude organization but not yet in our second one. Can we go ahead and accept the terms in the main one only?**

Hold off until the second organization is ready too. A platform that offers zero data retention (ZDR) to its customers from more than one organization separates eligible traffic in all of them before accepting the Platform Zero Data Retention terms. The reason is linking: accepting in one linked organization can also turn on ZDR in the others, and early acceptance can give ZDR to customers who aren't eligible. If your two organizations aren't linked, one acceptance doesn't cover both, so accept the terms in each of them once the separation is done everywhere.